Research mode in Claude can find sector benchmarks to compare against an organization's key metrics. A nonprofit might ask it for donor retention rates among organizations in its budget range (for example $500K-$1M annual), average gift sizes for similar mission areas, and program satisfaction scores for comparable nonprofits. The same prompt can go on to ask Claude to add the benchmarks as reference lines on the charts it has already made.